**Team and Enterprise controls for desktop extensions**

Team and Enterprise controls for Claude Desktop extensions include uploads, the allowlist, and device keys. With these organization-level controls, a Team or Enterprise organization can upload an extension for the organization and limit which extensions its members install. Desktop extensions are local MCP servers packaged as MCP Bundles, which are `.mcpb` files that Claude Desktop installs in a single click.